**Q: I run a support team. Does Anthropic show any customer that used Claude for customer support, and what happened to the money it saved?**

Anthropic's Claude enterprise solutions page features a large North American transportation company that uses Claude Platform, the offering for building with the Claude API. The company said: "Through using Claude, we’ve saved millions, which we have reinvested in upskilling our customer support agents." It added that it had empowered its agents to focus on the more complex issues that really require human care. Anthropic's page reported two figures for this customer: an 87% reduction in customer support time, and teams that were 30% more accurate.